**New to Claude Code here. Can I change which skills are visible without hand-editing JSON?**

The `/skills` menu does the editing for you. Open it, highlight the skill you want to change, and press `Space` to cycle through the visibility states. Pressing `Esc` saves your choice to `.claude/settings.local.json`, where it is written as an entry in the `skillOverrides` setting, the setting that controls skill visibility.

One label differs between the menu and the file. The state stored as `"user-invocable-only"`, which hides a skill from Claude but keeps it in the `/` menu, appears in the `/skills` menu as `user-only`.